When a store owner without Shopify or Wix receives a rewritten product file, the import is theirs to do, and they should check the first few products before letting it run. Claude is expected to lay out the sequence in plain terms: export to CSV, send the file, receive the corrected version, import and check. That instruction comes from the catalog refresh reference of the seo-ai-visibility skill in Anthropic's small-business plugin (knowledge-work-plugins repository).